**How a new knowledge document shows up in compliance activities**

When a Claude Security scan project gains a new knowledge document, the Claude Compliance API activity feed (`GET /v1/compliance/activities`) reports who created it and where it lives. The `actor` field identifies the creator. Three IDs locate the document: its memory ID in `memory_id` (for example "mem_..."), the scan project in `scan_project_id` (for example "spj_..."), and that project's workspace in `workspace_id` (for example "wrkspc_..."). The record is a `ClaudeSecurityKnowledgeDocumentCreated` object, and its `type` is `claude_security_knowledge_document_created`.